Freeing users for work that needs human creativity and strategic thinking was the goal Zoom set when it looked for ways to streamline workflows, and the company regarded generative AI as a possible means to that end. One supporting number was that 84% of leaders with AI-using teams said tasks were completed faster and productivity rose. That figure, cited in Anthropic's case study on Zoom, came from a Zoom-commissioned survey by Morning Consult.